The Model Safety Bug Bounty Program is Anthropic's ongoing HackerOne program for finding universal biological jailbreaks that surpass its Constitutional Classifiers system. Besides that standing work, it sometimes contains targeted programs. These are occasional, they sit inside the overall Program, and their purpose is to test the robustness of classifiers that Anthropic hopes to launch in the future.